# Reply to an internal ticket: "I enabled the Compliance API but can't read chats"

Thanks for attaching the response. Your organization is a standalone Claude Console organization, one that has no parent organization, and you are its organization admin. In an eligible standalone organization that is the role that enables the Compliance API (under Centralized Management it would be a parent organization owner), so your first step was correct.

This is what you received when listing chats with your Console Admin API key:

```json
{
  "error": {
    "type": "permission_error",
    "message": "Missing required scopes. Got: ['api:admin', 'read:compliance_activities'] Needed one of: ['read:compliance_user_data', 'read:org_audit']"
  }
}
```

The 403 comes from the key type. Content and directory endpoints require scopes that only a Compliance Access Key created in claude.ai can carry. A Console Admin API key calling one of them gets a 403 that names the scope the endpoint family needs. For chats, that scope is `read:compliance_user_data`, which also covers files, projects, project attachments, sessions, users, and group members. Deletes additionally need `delete:compliance_user_data`.

Ordinarily the fix is to create a Compliance Access Key with the read scope. That fix is closed to you: a standalone Claude Console organization cannot create a Compliance Access Key, so the content endpoints are not available to it. Creating another Console Admin API key would produce the same error.

The `Got` list does show `read:compliance_activities`, so your existing key carries the scope for the Activity Feed, the log of organization events. I suggest limiting the project to that feed.